**Deciding whether a Managed Agents session should have a budget**

In Claude Managed Agents (beta header `managed-agents-2026-04-01`), a budget is an enforced cap on what one session may spend. The choice belongs at the moment you call `sessions.create`, so work through these questions first.

**Will the session run unattended on an open-ended task?** Agents in that position have no natural stopping point on cost. Web research can stretch into another hundred fetches, and a coding loop can retry a flaky test all night. Both are cases for a budget.

**Might you want a cap later, even if not now?** Then set one now. Leaving out the `budget` field produces an uncapped session, and a session created that way can never gain a budget afterward.

**Are you unsure of the right number?** An early guess is not binding. For a session that was created with a budget, `sessions.update` can raise the cap, lower it or remove it. One limit applies when lowering: the new `max_list_cost` must stay above the list cost already consumed, and a value at or below it is rejected with a 400.

**Does every model the session can run have a public list price?** Budgets require this of all of them. If even one lacks a public list price, creation fails with `model_not_budgetable`.

| Situation | Outcome |
|---|---|
| `budget` omitted at creation | Uncapped, and no budget can be attached later |
| `budget` set at creation | Capped, and adjustable or removable through `sessions.update` |
| `budget` set, a model has no public list price | `sessions.create` fails with `model_not_budgetable` |